**One of our directors has a stake in the deal we're approving. Does the claude-for-legal written-consent skill just treat that director as unable to sign?**

No. During intake, the written-consent skill in Anthropic's corporate-legal plugin has Claude ask whether any director holds a material interest in the action being approved, and flag it if so. The skill does not rule that director out. Its position is that the conflicted director may still be able to sign, depending on state law and the nature of the conflict. It attaches two expectations: the consent should disclose the conflict, and the user should confirm. As with all output from the plugin, the result is a draft for attorney review.